Anthropic's forward deployed engineering (FDE) team is often asked how long it takes to get an enterprise agent into production. In the team's experience, the build itself is rarely the long pole, meaning the part that sets the timeline. Environment setup, system access, expert availability, scope definition, and sign-off are. Teams shorten the timeline by checking technical readiness before kickoff, naming subject matter experts (SMEs) with time actually allocated, and agreeing acceptance criteria with the approvers up front.